A ski resort's snow-report writer is scheduled to switch from Claude Opus 5.5 to Claude Fable 5.2 on Friday. While reviewing the account, the engineer notices that the workspace is under an old arrangement in which request data isn't kept.

That arrangement is legacy zero data retention (Legacy ZDR), and it has to be dealt with before any traffic moves. Claude Fable 5.2 requires 30-day data retention. It isn't available under Legacy ZDR unless Anthropic has expressly authorized it. If the engineer changes only the model ID, the Claude API rejects each request to Claude Fable 5.2 with a 400 `invalid_request_error`.

There are two ways forward: enable 30-day retention for a workspace, or contact the organization's Anthropic account team. One of them needs to happen ahead of Friday's switch to `claude-fable-5-2`.